**`NotRequired` won't import on Python 3.10**

*I'm using a TypedDict as the input schema for a tool in the Python Agent SDK and want one optional field. A teammate's code imports `NotRequired` from `typing`, but that fails for me on Python 3.10. What now?*

`NotRequired` is the right marker: when a TypedDict class is the `input_schema` of the `tool()` decorator, its `NotRequired` keys are left out of the schema's `required` list. The import depends on your Python version. On Python 3.11 and later, both names come from `typing`:

```python
from typing import NotRequired, TypedDict
```

Python 3.10's `typing` module has no `NotRequired`, so import both `TypedDict` and `NotRequired` from `typing_extensions`:

```python
from typing_extensions import NotRequired, TypedDict
```

The SDK installs `typing_extensions` on Python 3.10, so you already have it.